**Reply to a budget owner about a hill-climb's costs**

You asked three things about the eval hill-climb (`/claude-api hillclimb`) that we are running on our Claude-powered app, where each round tests one variant and writes its files to `vN/`.

*Where the total comes from.* We do not keep a running counter. Cumulative spend is derived from files: `sum(cost_usd)` over every `vN/results.jsonl`, plus the billed `usage` recorded on failed attempts in each variant's `errors.jsonl` sidecar. Failed attempts were billed, so they count against the budget. Our machine lacks the full report viewer, so `cost_usd` is computed from each result row's `model` × `usage`. With that viewer on disk, the viewer would derive it. The `$/run` and `spend` columns come from `cost_usd` in both setups.

*Why the HTML page shows no costs.* We have the lite report, which displays only the primary metric. The guardrail, perf, `$/run` and `spend` columns are in the markdown status table, which we paste under each round's headline in chat. With the full viewer we would point you to `report.html#tab=summary`, which is exactly that table, sortable, with the diff drawer one click away.

*Why the cheapest variant may not be marked best.* The label follows the test score. Consider an example with two rounds. A when-to-search rule in round 1 scores 0.70 on test and 0.73 on train at $2.97 per run. Round 2 sets `effort=medium` and scores 0.68 and 0.71 at $1.40 per run. Round 1 stays best even though round 2 is more recent and costs less than half as much.